A second call to action belongs in an email only when it suits the stage of the sequence. Otherwise each message carries a single primary one, written out as the text on the button plus the destination it leads to. Claude is given this one-primary-CTA-per-email rule by email-sequence, the skill for drafting multi-email campaigns in the Marketing plugin of Anthropic's knowledge-work-plugins repository.